**My email and calendar are connected to Claude Duet. Can I assume it now understands my job and start delegating?**

Check first. Your context is the foundation that Claude Duet (research preview) works from, so once your tools are connected, confirm that it can reach the right information and that it is aligned with your priorities. The simplest way is to ask it directly:

- "What do you know about me and my work?"
- "Based on my last few weeks of work, what do you think my priorities are?"

Read the answers and correct whatever is wrong. If something is missing that would help Claude Duet in future work, such as a project it didn't mention, fill in that gap in the same thread.